Widening the set of requests that a Claude Tag Bundle's credential matches cannot be done without supplying the credential's secret in the same request. Altering any setting in the credential's `auth` field carries the same requirement. No response returns the secret, so the caller cannot retrieve it from the API beforehand. Both conditions apply to Update Bundle Credential in Anthropic's beta organization API, called as `POST /v1/organizations/claude_tag/bundles/{bundle_id}/credentials/{credential_id}`.